**Finding the marketplaces that hold an organization's Plugins**

Plugins live in plugin marketplaces, some owned by the organization and some personal to its members. The Claude API shows both kinds, starting with the newest, through `GET /v1/organizations/plugin_marketplaces`, called List Plugin Marketplaces. If the marketplace's ID is already known, `GET /v1/organizations/plugin_marketplaces/{marketplace_id}` fetches that one alone; its name is Get Plugin Marketplace.